Swagger is an entry in the Claude marketplace on claude.com, where it appears under the tagline "Build, govern, and document APIs." The listing carries an "Add to Claude" option. Its opening description says that users can work with their APIs and their documentation through natural conversation using Swagger. The page, found at claude.com/marketplace/plugins/swagger, follows that description with a list of the tools that Swagger includes.